A tutorial written by a supported Claude model says the same thing, at the same level of quality and with the same ease of reading, as it would without being marked. The mark it carries is called Anthropic's text watermark. Generated text from supported Claude models includes it, and meaning, quality, and readability are left as they are.